# Dialogue: an agent needs a model the server predates

Two engineers who run self-hosted Claude Managed Agents against Amazon Bedrock talk through a model upgrade.

**Priya:** I want an agent on a model that came out after our server's release. Do I write the Bedrock ID in the agent definition?

**Tom:** No, use the Claude API ID, the same style as `claude-opus-5-6`. The server does the translation, which is why a definition survives a provider change untouched when the new provider serves that model.

**Priya:** How would an older server know a newer model?

**Tom:** On Bedrock it reads the model lists for exactly that purpose. The AWS identity needs `bedrock:ListFoundationModels` and `bedrock:ListInferenceProfiles` on resource `*`. If `inference.list_models` is `false`, the server skips that reading. In general, a model newer than the release might need adding to the server's settings.

**Priya:** Are the list permissions enough to call it?

**Tom:** They aren't. Calling takes `bedrock:InvokeModel` and `bedrock:InvokeModelWithResponseStream` on the models and inference profiles we use.

**Priya:** Suppose our account knows a model by a different ID.

**Tom:** Then map it in the settings file with the optional `model_id_overrides`. Both sides must name the same model.

```yaml
inference:
  provider: bedrock
  region: us-east-1
  model_id_overrides:
    claude-opus-5-6: us.anthropic.claude-opus-5-6
```

The setting exists for the other clouds as well. Claude Models on Google Cloud (Google managed) might use `claude-haiku-4-5: claude-haiku-4-5@20251001`, and Microsoft Foundry might use `claude-opus-5-6: team-a-opus`.

**Priya:** So moving to one of those would be invisible to my agent?

**Tom:** The model name would carry over. Some tools and agent settings depend on the provider, though, so check feature support before choosing.